**13,027 tokens before the first real user turn**

An embedded reference document can outweigh an agent's whole tool schema. One measured case on the Claude API had 12 tools totaling just 3,342 characters of JSON, next to a 30,395-character system prompt that carried a complete underwriting manual of roughly 12K tokens. Together they counted as 13,027 tokens. That figure was the static prefix (system prompt plus tools) reported for the example auto-insurance claims-adjuster agent in the Claude Cookbook's Cost Optimization guide, published August 9, 2026.